A data engineer named Ravi has a loop that keeps checking a bulk import long after it errored out, in case the job somehow recovers. His client talks to a Model Context Protocol server through MCP Tasks, the extension that lets servers hand back a pollable handle for slow operations, and those extra checks accomplish nothing.

Three of the five task statuses are terminal: `completed`, `failed`, and `cancelled`. Once a task reaches one of them, its state does not change again. A failed import stays failed, and a finished one keeps its outcome. Ravi's loop should exit the first time `tasks/get` reports any of those three values, then read `result` for a `completed` task or `error` for a `failed` one. The other two statuses, `working` and `input_required`, mean the task has not ended yet.